Claude Code needs a place on disk for the skills it downloads from claude.ai, and it uses `~/.claude/skills/synced/`. Because of that, a skill you write yourself at, say, `.claude/skills/Synced/SKILL.md` in a project is passed over, and the same holds in the personal and enterprise locations. Changing letter case doesn't avoid the conflict. Pick another folder name, since `synced` is reserved.